A logistics company's IT engineer wants to script which outside websites Claude can reach from the dispatch team's Slack channels, so the setup can live in version control. The Claude Tag API fits this job: it has endpoints for a Bundle's domain entries, the allow and block rules that select web requests. Two conditions apply. The API is in beta, and only Claude Enterprise organizations can use it, so the engineer should confirm the company's plan first.

Every call to the Bundle domain endpoints needs an Enterprise Admin API key together with the Claude Tag API headers. The beta header value for this API is `experimental-claude-tag-2026-10-21`. With the key and headers in place, the script can call URLs that begin with `https://api.anthropic.com/v1/organizations/claude_tag/bundles/{bundle_id}`.